**Plugins, skills, scheduled tasks, designs and slides in a Claude Desktop migration**

Uploaded plugins, saved skills, and scheduled tasks are skipped during Claude Desktop's migration to the Enterprise Admin Console when the matching feature is turned off. Optional plugins that the organization doesn't offer yet are skipped too, so marketplaces should be added on the **Plugins** page first. Changing these plugin, skill, or scheduled task settings afterward does not migrate what was skipped. If users have designs or slide decks, the administrator should turn on Design and Slides. These checks are made under **Organization settings > Desktop 3P**.